**Lists and nested blocks in Claude Code managed settings files**

`permissions.deny` and `sandbox.network.allowedDomains` are lists, and when two Claude Code managed settings files (`managed-settings.json` or files in `managed-settings.d/`) both set one, the lists combine with duplicates removed. Nested blocks such as `env` and `sandbox` merge key by key, with each inner key following the same merge rules. With these two files, both deny rules end up in the policy:

```json
{ "permissions": { "deny": ["Read(./.env)"] } }
```

```json
{ "permissions": { "deny": ["Read(./secrets/**)"] } }
```